**Q: I set `ANTHROPIC_PROFILE` assuming it's identical to `ant --profile`, yet my old API key keeps getting used. Why?**

The two are not equivalent in the Anthropic CLI (`ant`). Both name a profile, a stored login for the Claude API, but with the `ANTHROPIC_PROFILE` environment variable, `ANTHROPIC_API_KEY`, `ANTHROPIC_AUTH_TOKEN` and `ANTHROPIC_BASE_URL` still win. Your exported key is therefore matched first. Either unset the competing variables or, on `ant` 2.17.0 or later, pass `--profile <name>`, which makes the request ignore all three. One command is excluded from that second fix: `ant beta:worker` ignores `--profile`, so the flag has no effect there.